**Q: I keep seeing `TOOL_CATALOG` in the agent-sdk-workshop and figured it was a flat list of tool functions. What's really in it?**

A: It is a Python dict, found at the bottom of `02-breakouts/_shared/tool_library.py` in Anthropic's agent-sdk-workshop repository. Each key is the name of a tool category. Each value is a tuple of two items: the category's server, built with the Agent SDK's `create_sdk_mcp_server()`, and a list of the full names of that category's tools.

```python
TOOL_CATALOG = {
    ...
    "notifications": (
        notifications_server,
        ["mcp__notifications__send_slack_message"],
    ),
}
```

The names are strings of the form `mcp__<category>__<tool_name>`, not function objects. The functions themselves go in the server's `tools` list. A category with more tools has a longer list of names in its tuple.